To keep things tidy, a developer at a landscaping company wants every login address for a crew-dispatch tool under one hostname, including the page where supervisors type their passwords.

That plan breaks OAuth sign-in for an MCP server behind an MCP tunnel in Claude Enterprise, because a sign-in has two callers with different reach:

| Caller | What it calls | Where that must be |
| --- | --- | --- |
| The member's browser | Authorization endpoint | Public, or on a corporate network the device is on |
| Claude | Metadata, token endpoint, any dynamic client registration endpoint | Public, or on a tunnel hostname |

A tunnel hostname, such as `https://auth.abc123.tunnel.anthropic.com`, takes connections from Claude alone, so a supervisor's browser can't load a sign-in page there. The developer leaves the authorization endpoint on the corporate network and moves only the endpoints that Claude calls onto the tunnel.